**Q: I assumed a thinking block is only usable by the exact Claude model that generated it. Is that right?**

That is too strict. With preserved thinking on the Claude API, a replayed `thinking` block goes through a model check, which compares the model now reading the block with the producing model recorded in the block's `signature`. The check passes in two cases: the reader is the model that produced the block, or the reader belongs to a fixed set of other models that read that model's blocks. Claude Fable 5.1, for example, reads thinking produced by Claude Opus 5 and Claude Fable 5.

Because the set is fixed, look up your pair before relying on it. The Preserved thinking page lists the pairs under "Which model switches keep the reasoning on the Claude API".